**Q: New to Claude Code here. What does an entry in `deniedMcpServers` actually look like, and is anything blocked if I never touch it?**

`deniedMcpServers` is an array of objects, and each object describes one MCP server to block using exactly one key: `serverName`, `serverCommand` or `serverUrl`. Don't combine two keys in the same object. This example blocks the server named `filesystem`:

```json
{
  "deniedMcpServers": [
    { "serverName": "filesystem" }
  ]
}
```

The setting is unset by default, so the denylist blocks no server until you add an entry. Writing an empty array, `"deniedMcpServers": []`, has the same result and blocks nothing either.